**How much of the bill is searching the web**

Jonas leads a market research team and suspects that looking things up online accounts for much of his analysts' Claude cost. His current export shows one figure per analyst and an empty column beside it.

That column is `cost_type` in the legacy Claude Enterprise endpoint `GET /v1/organizations/analytics/user_cost_report`. It names the cost component of a row: `tokens`, `web_search` or `code_execution`. It is null when the row is the combined total, which is what Jonas has been getting. Adding `group_by[]=cost_type` returns one row per component.

```bash
curl -G https://api.anthropic.com/v1/organizations/analytics/user_cost_report \
    -H 'anthropic-version: 2026-10-21' \
    -H "Authorization: Bearer $ANTHROPIC_API_KEY" \
    -d 'starting_at=2026-09-01T00:00:00Z' \
    -d 'group_by[]=cost_type'
```

These extra rows do not count toward `limit`, so a page can hold more rows than `limit`. The call needs a `read:analytics` key, and new integrations should use `GET /v1/organizations/analytics/cost`.